`claude-3-5-sonnet-20240620` and `claude-3-5-sonnet-20241022` are the model IDs of the Claude Sonnet 3.5 models, whose deprecation was announced on August 13, 2025. The announcement scheduled their retirement for October 28, 2025. The recommended replacement was Claude Sonnet 4.5, model ID `claude-sonnet-4-5-20250929`, for improved performance and capabilities. Once the models were retired on October 28, all requests to them returned an error.